**How the grader reads a text rubric**

Freeform text is how the grader handles a rubric written as text, whether the author used markdown or plain text; both formats are accepted. The rubric is the part of a deployment's defined outcome that explains how the result is graded. In Terraform, with the `anthropics/anthropic` provider, that string is exposed read-only by the `anthropic_beta_deployment` data source as the `content` attribute under `initial_events.user_define_outcome.rubric.text`.

```text
initial_events
  user_define_outcome
    rubric
      text
        content   (String)
```